**What should my MCP server do when a request needs a client feature that the client never declared?**

Return an error. Under the Model Context Protocol (MCP) specification 2026-07-28, a server MUST NOT rely on capabilities the client has not declared. Clients declare them on every request in the `_meta` field `io.modelcontextprotocol/clientCapabilities`.

If processing the request requires a capability that is absent from that field, the server MUST return `MissingRequiredClientCapabilityError`, which has code `-32021`. The error's `data.requiredCapabilities` lists the missing capabilities. On HTTP, the response status MUST be `400 Bad Request`.

A different error applies when the `io.modelcontextprotocol/clientCapabilities` field is missing altogether: that request is malformed and MUST be rejected with `-32602` (Invalid params), also with HTTP status `400 Bad Request`.